The change ticket at a car rental company reads "shut down old host, then tidy up." A reviewer asks what happens if the surviving host turns out not to answer Claude's fleet availability lookups.

For a Claude Enterprise MCP tunnel that runs on several clusters or hosts, removing one install of the tunnel stack puts the checks before the shutdown:

1. Record which installs share the certificate authority (CA).
2. Move the CA, only if a Docker Compose first host is leaving and added hosts that use its certificate stay.
3. Test that a remaining install serves calls.
4. Stop the departing install.
5. Revoke its tokens.
6. Revoke its CA if nothing else uses it.
7. Delete its credentials.

If another install shares the connect token, keep that token through all seven steps and replace it on that install at the very end. For the last install, remove the tunnel instead.